**Questions and answers about Glean's Claude marketplace listing**

*What is being offered?*
Glean is listed in the Claude marketplace as a connector. Glean's Remote MCP server is the means by which it brings enterprise context, a company's internal information, to Claude and to other AI tools.

*Can it help locate a colleague?*
According to the listing, yes. Employees can be found in three ways: by name, by role or by expertise. A person who knows only the skill they need, and not who has it, would be relying on the third.

*Does it reach email, meetings and individual files?*
The listing says the connector can access emails in both Gmail and Outlook, look up the details of meetings, and read specific documents.

*How many tools does it include?*
Eight. In the order listed, they are `search`, `code_search`, `employee_search`, `chat`, `gmail_search`, `outlook_search`, `meeting_lookup` and `read_document`.

*Is Claude the only application it serves?*
No. The listing refers to "Claude and other MCP-enabled applications" and says that Glean gives them deep knowledge of a company's context wherever the user works. Its phrase for this role is an AI assistant's "enterprise memory."

*What does the listing say about automation?*
It states that "Custom agent workflows enable powerful automation tailored to your organization." That sentence is the listing's own claim about Glean.